Anthropic's session-report skill for Claude Code divides the work between its HTML template and Claude. The template supplies the interactivity: sorting, expand/collapse and block-character bars. Claude's job is data and narrative rather than markup, and its commentary is to be terse and specific, citing actual project names, numbers and timestamps from the analyzer's JSON. As the last step, Claude reports the saved file path to the user and does not open or render the file.